A research software engineer has a long job with many dependent steps. Two models have failed to finish it, even when told to work as hard as possible.

Lydia Hallie's July 7, 2026 article on Claude Code points to Claude Fable for this case; the article names Claude Fable 5 as an example of a larger model. Hallie writes that the larger model's advantage is most pronounced with Fable, which pulls furthest ahead on long, multi-step work. In Anthropic's testing, it finished jobs that Opus and Sonnet can't reach at any effort level, the setting that controls how much work Claude does.

Fable also costs the most per token, the unit of text a model generates. Hallie gives that as a reason to save it for work that genuinely needs it, which describes the engineer's stalled job but not routine edits.